**What counts as passing when the Claude API tests a telemetry destination? Is any reply from my server good enough?**

Only a 2xx status counts. In the response from `POST /v1/organizations/telemetry_destinations/{destination_id}/test`, the `result` field takes one of two forms:

- `TelemetryDestinationTestSuccess`, with `type: "success"`, means the destination answered the test span with a 2xx status.
- `TelemetryDestinationTestFailure`, with `type: "failure"`, means the test span was not delivered. The reason is in its `error` string.

A server that replies with a 403, for instance, has answered but still fails the test, and `error` would read like `HTTP error (status 403)`. Both forms arrive inside an HTTP 200 response.